**Shipped a patch for lost reasoning on Claude Fable 5.1. Request pass rate went up. Done?**

Pass rate is the wrong unit. Preserved thinking, the Claude API check that keeps earlier `thinking` blocks valid only while the history before them is unchanged, is measured in conversations that keep their reasoning, not requests that pass.

For each Claude Fable 5.1 conversation, ask two things: did it break, and at which turn? That per-conversation count tells you whether the patch worked. Request-level numbers mislead because a stale block fails again on every later request that replays it, so a single break gets counted many times.